# How to Support Long Sessions on the 5.5 Models in commerce-agents

These steps apply to the shopping and merchant agents in the anthropics/commerce-agents repository when they run on a Claude 5.5 model.

**1. Check the runtime.** The Agent SDK and Managed Agents compact long sessions themselves and need no setting. The remaining steps concern the Messages API runtimes only.

**2. Know the default limit.** On the 5.5 models these runtimes only append to the stored conversation and never trim it, so the model's context window bounds the session. A turn that reaches the window ends with a notice to start a new conversation, and the API refuses a longer one.

**3. Turn on clearing.** The config field `clear_tool_results_above_tokens` enables the API's server-side context editing. When a request exceeds the given number of input tokens, the server drops the oldest tool results from its own copy of the conversation before the model reads it and keeps the most recent three, which is the API's default.

**4. Use 100,000.** The field ships at 0, meaning off, because the feature is in beta on every platform. The deployment guide names the API's own default trigger, 100,000, as the value to use: each clearing re-reads the messages that follow the cleared results instead of taking them from cache.

**5. Let the beta header pass.** Requests carrying the field send the beta name `context-management-2025-06-27` through the SDK's `betas` parameter. It becomes the `anthropic-beta` header, and on the Bedrock Invoke API it also goes into the body's `anthropic_beta` list. Any gateway in front of the API has to let the header through.

**6. Watch the logs.** A call on which the server cleared something logs one more line with the counts. The stored history, its signed thinking blocks and the gates' session state do not change.